# Claude Fable 5: Lifecycle, Capabilities and Its Mythos Counterpart

Claude Fable 5 came out on June 9, 2026, and is called on the Claude API with the model ID `claude-fable-5`. It is now a legacy model: a newer member of the family, Claude Fable 5.2, holds the position of current Fable model. Developers can still send requests to Claude Fable 5, although Anthropic suggests that they consider migrating to Claude Fable 5.2.

The formal lifecycle status of Claude Fable 5 is "Active (legacy)". Retirement will come no sooner than June 9, 2027, one year after release. That date is the earliest possible retirement, and it should not be read as a scheduled shutdown day.

## What the model handles

Claude Fable 5 accepts text and images and returns text. Its context window holds 1M tokens, and a single response on the synchronous Messages API can run to 128K tokens.

Two dates describe its knowledge. The reliable knowledge cutoff marks the point through which a model's knowledge is most extensive and dependable, and for Claude Fable 5 it is January 2026. The training data cutoff is January 2026 as well.

## Relationship to Claude Mythos 5

Claude Mythos 5 has the same specifications and the same pricing as Claude Fable 5. The two differ in purpose and access. Anthropic offers Claude Mythos 5 separately, for defensive cybersecurity workflows, and only organizations verified through one of Anthropic's verification programs can use it. The Cyber Verification Program is one such program. A team that already knows the limits and prices of Claude Fable 5 therefore knows those of Claude Mythos 5, but it needs verification before it can get access.